**Adaptive thinking**

Adaptive thinking on Claude Platform fits the amount of Claude's pre-answer reasoning to the request. With it, Claude Opus 5.6 (`claude-opus-5-6`) thinks little or not at all about a question that asks for a single fact, and it thinks at length about a tricky bug. A Messages API request selects it by setting `thinking` to `{"type": "adaptive"}`.